How far back should the history go, how far ahead the forecast, and how detailed should each statement be? An associate setting up a first forecast for a consumer goods company is asking exactly this. The initiating-coverage skill, in the equity-research plugin of Anthropic's anthropics/financial-services repository, sets ranges in its quality checklist for initiation reports. The XLS financial model should hold 3-5 years of historical data and 5 years of forward projections, running from FY+1 through FY+5, where FY means fiscal year. Revenue must be broken down by product, geography and channel. The three statements have line-item ranges: a full P&L (profit and loss statement) with 40-50 line items, a full cash flow statement with 30-40, and a full balance sheet with 35-45.